**Who chooses the next step after a SaaS review**

After Claude reviews a subscription agreement, the lawyer decides what happens next, choosing from a set of options at the end of the output. The defaults are draft the X, escalate, get more facts, watch and wait, or something else, and these five may be adapted because the options should fit that review's results. This menu is the next-steps decision tree from `## Outputs` in CLAUDE.md, and the saas-msa-review skill in Anthropic's claude-for-legal repository requires ending with it.